The advisor in Claude Managed Agents is a model that a session can consult mid-turn, enabled with `advisor: {type: "enabled", model}` in the `multiagent` configuration. The feature uses consultation threads for these consultations. Its delivery comes in two forms: it is either plaintext or redacted, so a developer should not assume that advisor delivery is always plaintext.